Three hundred amateur sports clubs pay for a match-report writer built on Claude. Every club uploads its own tone rules, and the developer tells them apart by prefixing each upload with a club ID.

A prefix is only a label. In the Skills API on Claude Platform, custom Skills (uploaded folders of instructions, scripts and resources) are isolated by workspace, so a multitenant product should create one workspace per tenant. That gives each club's Skills hard isolation from every other club's. An organization can have up to 1,000 workspaces by default, and the account team handles requests for more.

On Claude Platform on AWS and on Claude Models on Google Cloud (Anthropic managed), the cloud provider's IAM controls access to workspaces. Check those access rules before counting on workspaces to separate tenants there.